Once a Claude API key is archived or expired, it can't be turned back on. Disabling is different: a disabled key can return to the `active` status. The state of the key therefore decides whether the beta organization API's Enable API Key endpoint, `POST /v1/organizations/api_keys/{api_key_id}/enable`, is of any use. It handles disabled keys, apart from Admin API keys, which need the Console.